**Confirming that the Vercel connector is live**

After saving the Vercel connector in Claude Tag, an admin can confirm it works by looking for Vercel among the things Claude reports it can access. Seeing Vercel listed means the connector is live. To get that list, pick a channel that has the connector on, start a new thread rather than reusing an old one, and ask:

```text
@Claude what can you access from this channel?
```